**All my prompts are small, maybe 5,000 tokens. Just give me the Claude Haiku 5.5 rates.**

At that size you are in the tier for prompts up to 100,000 tokens. Claude Haiku 5.5 charges these prices per million tokens:

| Item | Price |
| :-- | :-- |
| Input | $0.10 |
| Output | $0.50 |
| 5-minute cache write | $0.125 |
| 1-hour cache write | $0.20 |
| Cache read | $0.01 |

The last three rows apply to prompt caching: a write stores prompt content in the cache, and a read reuses it. As a worked example, 2,000 uncached requests of 5,000 input tokens total 10 million tokens, which is $1 of input. Prompts over 100,000 tokens are priced on a separate, higher tier.